**Q: My understanding is that the Skill Creator plugin is only for writing a brand-new skill. I already have a few skills, so there's nothing in it for me, right?**

That's mistaken. The Claude marketplace listing for Skill Creator gives four situations in which to use it, and building a skill from scratch is only the first. The second is updating or optimizing an existing skill. The third is running evals, meaning evaluations, to test a skill. The fourth is benchmarking skill performance "with variance analysis," in the listing's words. Because you already have skills, the last three uses are the ones that apply to you: you can revise one of them, test it with evals, or benchmark how it performs.